"Better code review behavior" was an item on the Claude Code GitHub Action roadmap, the plan that outlined the action's path to `v1.0`. It had two parts. The first was support for inline comments placed on specific lines, and the second was higher quality reviews with more actionable feedback. The item is listed without strikethrough in ROADMAP.md of the anthropics/claude-code-action repository.